"Look at this" describes an activity and gives Claude nothing to verify, so it invites an open-ended report. "Post the project status and tag me when it's up" describes a result that Claude can check. The second style is the habit to follow with Claude Tag in Slack, known as naming the outcome: open the task with a sentence stating the verifiable result, and leave the choice of steps to Claude.